**Q: Where does the content mode for OpenTelemetry traces get set in the Anthropic Go SDK? I've been hunting for the option name.**

It's a client option called `option.WithOpenTelemetryTracesContentMode`, which you pass to `anthropic.NewClient`. The argument is a content mode constant from the same `option` package, for instance `option.OpenTelemetryContentModeContent`. This client selects that mode and also receives its own tracer provider:

```go
client := anthropic.NewClient(
    option.WithTracerProvider(provider),
    option.WithOpenTelemetryTracesContentMode(option.OpenTelemetryContentModeContent),
)
```

Watch the naming, since the two identifiers differ slightly. The option function includes the word `Traces` (`WithOpenTelemetryTracesContentMode`), while the constant does not (`OpenTelemetryContentModeContent`). In this snippet, `provider` is an OpenTelemetry tracer provider that you created earlier.